**Claude's context window is 200K tokens, right? And I can fill all of it?**

Both assumptions need updating. The context window, the amount of information Claude can work with in a single chat, varies with the model you use. On paid Claude plans, the newest models support up to a 1M token context window, while other models support 500K or 200K tokens. So 200K is correct only for some models. You also can't fill the entire window with conversation: a portion is always reserved for Claude's response, which makes the longest possible conversation slightly smaller than the full window, whichever size your model supports.